A support report to your Anthropic account team, for a Claude Enterprise MCP tunnel that still fails after the documented fix, has four parts: the tunnel ID and domain, the time of the failure, the output of the tunnel client's `doctor` command, and the log lines. Review the log lines for sensitive data before sending them. On Helm, with the default install name `mcp-tunnel`, this command produces the `doctor` output, with `<pod>` replaced by a pod name:

```bash
kubectl -n mcp-tunnel exec <pod> -c tunnel-client -- \
  /tunnel-client doctor --config /etc/tunnel-client/config/tunnel-client-config.yaml
```